**Collect first, send once: answering every tool request in a turn**

To answer all the tools that `claude-opus-5-6` requests in one response, gather the outputs before contacting the Claude API again. An inner `for` loop runs each requested tool through your `run_tool` function, while the outer `while` loop repeats until `stop_reason` is no longer `"tool_use"`. With the Anthropic Python SDK `client`, your `tools` definitions and the `messages` history, the gathering happens in a list reset on each pass, named `tool_results`.

```python
response = client.messages.create(
    model="claude-opus-5-6", max_tokens=1024, tools=tools, messages=messages
)

while response.stop_reason == "tool_use":
    tool_results = []
    for block in response.content:
        if block.type == "tool_use":
            result = run_tool(block.name, block.input)
            tool_results.append(
                {"type": "tool_result", "tool_use_id": block.id, "content": json.dumps(result)}
            )

    messages.append({"role": "assistant", "content": response.content})
    messages.append({"role": "user", "content": tool_results})

    response = client.messages.create(
        model="claude-opus-5-6", max_tokens=1024, tools=tools, messages=messages
    )
```